**What can still happen after you stop an agent's MCP access**

An MCP call in progress may complete even though you just removed the MCP entries from an agent in self-hosted Claude Managed Agents; it is new calls under the grant that fail. Restoring an entry before every server has restarted makes a held token usable once more. The person who authored the agent isn't blocked either, since other allowed agents remain available to them. Keep these gaps in mind when ending access given through workload authorization grants, which are in beta.